The lift-ticket team at a ski resort keeps resending the same list of GitHub repositories for Claude, hoping that a rejection of two entries was a passing glitch. It comes back every time.

Their requests go to the Claude Tag API (beta, Claude Enterprise organizations only), which answers with status `400` and the code `repository_not_available`. An added entry names nothing that Claude's GitHub App reaches in a connected GitHub organization, so the fix starts with the entries themselves. The response lists them in `error.details.repositories`. For each one, the team checks two places:

1. The GitHub organization's connection in claude.ai.
2. The installation of Claude's GitHub App.

Both places matter, because the error concerns what the App reaches within a GitHub organization that is connected in claude.ai.